**Why skipping old team habits costs more with an agent**

A decision left unposted after a meeting does not exist for an AI agent, which depends on what is written down and accessible. Sharing decisions, like most practices recommended for teams of people and agents, was already a good habit before agents arrived. Adding an agent raises the cost of dropping such habits, a point that Claude Academy makes in its course on building effective human-agent teams.